A knitting-pattern app has Claude hand finished patterns to a `save_pattern` tool. Since the team made patterns appear row by row during generation, a garbled one occasionally reaches their code, and they suspect the change broke Claude's output.

The change was `eager_input_streaming: true` on the tool definition in a streamed Claude API request. It turns off buffering of each input parameter, and without buffering the API neither validates nor coerces the parameter. The broken input existed before: with the buffered default, the server would have delivered that same parameter as a single string value. Eager mode moves the failure to the client and does not create it, so the app keeps the live display and validates input itself. One exception: on Claude Opus 5.6 and Claude Sonnet 5.6, a tool that also sets `strict: true` is still checked, and its input can arrive all at once at the end.